Two former law school classmates are setting up the same legal assistant. One works at a manufacturer, the other runs a two-person office, and neither is sure which description fits. The `/cold-start-interview` skill of the litigation-legal plugin, in the anthropics/claude-for-legal repository, describes each role by its daily work.

In-house counsel own many matters at once, most of them run by outside firms, and status rollups and board memos are part of the job. Firm associates or paralegals go deep on one or a few matters, doing brief drafting, discovery, deposition prep and document review. Solo or small-firm lawyers intake, triage, advise and draft with no partner above them and no reserve or board-memo layer. Their economics are contingency or retainer, not billable hours to a large client.

The manufacturer's lawyer fits in-house, and her classmate fits solo or small firm.